Versions 4.5, 4.6, 4.7, 4.8, 5, 5.5 and 5.6 of one model family can handle customer requests under Enterprise Frontier Safeguards (EFS), which stores customers' safety data in a bucket that the serving company or the customer holds. All seven are in beta on the Messages API, through the Claude API or Claude Models on Google Cloud (Anthropic managed). None of them is on the EFS lists for Claude Models on Google Cloud (Google managed) or Amazon Bedrock (bedrock-runtime). The family with these seven versions is Claude Opus.